Environment variables and the setup script of a Claude Code cloud environment can be read by anyone who uses that environment. The environment dialog says so in a note under **Environment variables** and warns against putting secrets there. In an Anthropic-hosted environment, a key that the agent proxy can attach to requests should be stored as a network secret instead, which is added once on the environment for the hosts you list.